In the Enterprise-Managed Authorization flow of the Model Context Protocol (MCP), the steps after login turn an ID Token into server access. The MCP client exchanges its stored ID Token at the enterprise identity provider (IdP) for an Identity Assertion JWT Authorization Grant (ID-JAG), and the IdP evaluates policy before it responds. Next, the client sends a token request with the ID-JAG to the MCP Authorization Server. That server validates the ID-JAG and returns an MCP access token, which the client uses to call the MCP Resource Server.